Two programs share a laptop at a translation bureau, and they behave differently. A glossary builder hands a credential to the Claude SDK in its code. A quick-draft script creates its client with no arguments. The translator who maintains them has `ANTHROPIC_API_KEY` exported in her shell and has also run `ant auth login`.

The order of precedence explains the difference. A credential passed to the SDK in code ranks above the environment variable, so the glossary builder uses its own. The quick-draft script passes nothing, so the SDK takes `ANTHROPIC_API_KEY`. While that variable is set, neither the SDK nor the `ant` CLI goes looking for a CLI sign-in or for Workload Identity Federation (short-lived tokens for CI, servers, and clusters).

To see which credential the CLI is using, she can run:

```bash
ant auth status
```